A portfolio manager reading a draft report sees a figure for what the whole business is worth and wants to know how much of it is left for ordinary shareholders. In the Task 3 valuation workflow of the initiating-coverage skill (Anthropic's financial-services repository, equity-research plugin), a fixed bridge leads from enterprise value to equity value. It subtracts net debt, defined as debt minus cash, adds non-operating assets, and subtracts minority interest and preferred stock. The workflow's illustrative example reads:

```
Enterprise Value                 $5,069M
- Net Debt (Debt - Cash)         ($450M)
+ Non-operating Assets           $0M
- Minority Interest              $0M
- Preferred Stock                $0M
= Equity Value                   $4,619M
```

Only net debt changes the result in this example, yet the three zero lines still appear in the bridge. The debt and cash figures come from the balance sheet data in the Task 2 financial model.